**Q: An unlabeled Word document embeds content from a blocked workbook. Will Claude's label blocking catch that? And what about files Claude makes itself?**

It catches neither. Sensitivity label blocking, in beta for Claude Enterprise plans, checks only a document's own Microsoft Purview label against your organization's list. Linked or embedded content inside the document isn't checked, so the workbook's label doesn't cause the Word document to be blocked.

Content that Claude creates is also outside the check. New files and new emails made by Claude aren't compared with your list of blocked labels.